**Can Claude launch a desktop app with a window through the bash tool?**

GUI applications aren't supported. The bash tool on the Claude API gives Claude a way to request shell commands, and the session your application runs them in is command-line only. Claude sends the command in a `tool_use` block, and your application returns the output in a `tool_result` block.

Plan the work around command-line programs instead. Running `pytest`, building with `npm run build`, searching with `grep` and archiving with `tar` all fit the session, while a program that has to be operated through a graphical window does not.